**Two MCP annoyances in Claude Code: my claude.ai connectors are missing from the server list with no explanation, and background tasks finish with a meaningless ID. Any fix?**

Claude Code 2.1.359 (January 5, 2027) addressed both. For the first, `claude mcp list` and `claude mcp get` began saying when your claude.ai connectors couldn't be loaded, so a loading failure is reported to you.

For the second, background MCP tasks (tasks that an MCP server runs in the background) began showing the server's status message in `/tasks` while they run. When such a task completes, the status message appears in place of the raw task ID. Check your install with `claude --version` if you still see the older behavior.